**Self-test with answers: capabilities and prompting of current Claude models**

These questions concern Anthropic's current lineup: Claude Fable 5.2, Claude Opus 5.6, Claude Sonnet 5.6 and Claude Haiku 5.5.

**Q1. A colleague recalls four strengths of these models: reasoning, coding, image processing and multilingual tasks. Which two are missing?**
Honesty and long-context handling. With them, Anthropic's list has six entries.

**Q2. An archive wants to describe scanned postcards written in Portuguese, German and Japanese. Which strengths apply?**
Image processing covers the scans, and multilingual ability covers the three languages. All four current models excel at both, and all take text and image input while producing text output.

**Q3. An engineer plans to pass Claude Opus 5.6 a long specification plus source files and ask where the code departs from the spec. Does the task suit the model?**
Yes. It calls for handling a long context, reasoning about it, and understanding code, and all three are strengths of current Claude models, including Claude Opus 5.6.

**Q4. Claude Sonnet 5.6 writes several paragraphs per postcard, but the catalog field needs one line. What should the archive do?**
Use prompt engineering, the practice of shaping the prompt to guide the output. An instruction such as "Describe each postcard in one sentence, in English" steers the model toward the length the catalog needs.

**Q5. Must the archive look in separate places for general prompting advice and for advice tied to a particular model?**
No. Anthropic's Prompting best practices guide contains general guidance and model-specific guidance together.